**Two retrieval paths: two citation handlers?**

*Our Messages API chatbot on `claude-opus-5-6` gets some `search_result` blocks from a custom tool and others pasted into the user turn. Must I branch on the origin?*

A single handler is enough. Whether a result arrives in a tool result or at the top level of a user message, `claude-opus-5-6` and the other models that support search results attach `search_result_location` citations automatically when they use its information. No special prompting is required.

The condition is that citations are enabled. They default to off, so set `"citations": {"enabled": true}`, with the same setting on every result in the request. A prompt that asks for only JSON might yield few or no citations. In Managed Agents, `agent.message` events don't include citations.